An independent consultant has just signed a wholesale bakery as a client. She has a folder of recorded staff conversations in text form, some old documents and a spreadsheet export, and she needs to turn them into a clear account of who does what and with which tools.

FDE App, a plugin in the Claude marketplace, includes a "map" component for this work. Its listing says that map maps how a company really runs. It covers the company profile, tools and data architecture, roles, workflows and step-by-step SOPs (standard operating procedures). It also covers interview plans and the intake of transcripts, documents and exports. The consultant's folder contains those three kinds of material, so she can bring them in through map, and she can use an interview plan for the bakery staff she has not yet spoken with.